A fault can make an Access Transparency event show up late on the Activity Feed without the event being lost. For an enrolled organization whose transparency log (beta) has been created, appending to the log comes first and serving through the Compliance API comes second. When the feed cannot get the event's log position, it holds the event back until remediation. The event then surfaces complete with the value the feed was waiting for, `transparency_log_leaf_index`.